Ten comparable deals form the yardstick when Claude checks how a Radix deal's operating expenses stack up. They are the closest matches within the same account, selected first on year built, building type, asset class and quality, with market and size applied afterward. The skill that runs this comparison is `expense-benchmark`, which is included in the Radix Underwriting plugin on the Claude marketplace.